**Q: If I already pasted my lesson earlier in the chat, will the k12-lesson-differentiation skill make me send it again? I'm assuming it doesn't.**

Correct. Step 1 of the k12-lesson-differentiation skill, in Anthropic's GitHub repository anthropics/k12-teacher-skills, calls this Scenario A: the lesson is already in the conversation, so Claude is told to use it directly and not re-ask. In Scenario B you upload a lesson and Claude reads it first. If the file is unreadable, Claude should say so and ask you to re-share, never silently fabricate. In Scenario B2 you link a URL, which Claude fetches and reads, asking for a paste or upload if the fetch fails. In Scenario C there is no source lesson, so Claude asks the clarifying question from the subject's reference file before proceeding.